Two teammates set up a product-roadmap assistant. One typed the server address as `https://mcp.linear.app/mcp` in the agent, and the other saved the login under `https://MCP.Linear.app/mcp/`. A reviewer flags the difference and proposes a script that forces the strings to be identical.

Claude Managed Agents doesn't need the script for this case. A vault, the platform's credential store, pairs each MCP (Model Context Protocol) credential with a server through the credential's `mcp_server_url`, and the comparison is normalized rather than byte-exact. Scheme and host are lowercased, and default ports and trailing slashes are stripped. Different host casing, an explicitly written default port or a trailing slash won't break the match, so the two addresses above match. Normalization has limits: a different path, subdomain or non-default port does break it.